**Turning effort up while reasoning is off**

A localization studio translates video game dialogue with the Claude API and has thinking turned off. For a difficult chapter, the developer raises the effort level, `output_config.effort`, to `xhigh` and leaves everything else alone. The request comes back as a 400 `invalid_request_error`:

```text
output_config.effort 'xhigh' is not supported when thinking is disabled on this model. Use effort 'high' or below, or enable thinking.
```

Some Claude models limit effort whenever thinking is off. The limit applies to both ways of turning it off: `thinking: {"type": "disabled"}`, and `thinking: {"type": "between_tools"}`, the value that only Claude Sonnet 5.5 accepts. On the affected models, both `xhigh` and `max` trigger the error, so trying `max` won't help.

The studio can drop to `high` or below and keep thinking off. To get `xhigh` for that chapter, it omits the `thinking` field or sends `thinking: {"type": "adaptive"}`.